**Changing headers for one code path without touching the shared client**

*Experienced .NET dev, first Claude project. One background task needs its own header values. I assumed I'd have to set them on the client and reset them afterward. Is there a cleaner way?*

No set-and-reset step is needed. The Anthropic C# SDK has `WithOptions`, which takes a lambda over the current options and returns a copy of the client. Put the new `ExtraHeaders` dictionary in a `with` expression:

```csharp
var taskClient = client.WithOptions(options => options with
{
    ExtraHeaders = new Dictionary<string, string> { ["anthropic-workspace-id"] = "wrkspc_other" },
});
```

Requests made through `taskClient` send those headers to the Claude API. The original `client` keeps its settings, so the rest of the application behaves as before. Capture the return value and make the background task's calls on it.